The logs of a home-renovation estimator show an unusual entry. A retry after a Claude refusal failed with status 529 rather than 400, and the developer wonders whether the credit token is now useless:

```text
fallback_credit_token: redemption temporarily unavailable
```

It isn't a verdict on the token. Fallback credit, the Claude Platform beta behind the `fallback-credit-2026-07-01` header, gives refusals a token so that a retry on another model doesn't pay to cache the conversation twice. Its other token errors are 400 `invalid_request_error` responses. This one is a 529 `overloaded_error`, and it means the token can't be checked at the moment.

Keep the token and send the same request again within the 5 minutes. The SDK retries this status automatically. Once more than 5 minutes have passed, the API answers `fallback_credit_token: has expired; retry without it`, and the retry goes out with no token.